**Q: Bulk export from Salesforce: which calls, and how does paging work?**

A Salesforce Bulk API 2.0 query job takes three calls, as laid out in the salesforce-api skill of Anthropic's claude-tag-plugins repository. First, create the job with `POST /jobs/query`, choosing `query` or `queryAll` as the operation and supplying the SOQL statement:

```
{operation:"query"|"queryAll", query:"SELECT ..."}
```

Second, poll `GET /jobs/query/{jobId}` for the job's status, since bulk jobs run asynchronously. Third, download the rows as CSV from `GET /jobs/query/{jobId}/results`, which takes the params `locator` and `maxRecords`. Paging relies on the `Sforce-Locator` header, the continuation token for bulk query results.